The IT lead at a game studio has limited which files and websites an AI coding tool's commands can touch, but he has a worry: individual programmers could add their own exceptions so that more commands skip those limits. The limits are Claude Code's sandbox, which restricts the files and websites that Claude's commands can reach. Alongside it is a list of commands that run outside the sandbox. Since the week of December 7–11, 2026, admins can keep people from adding to that list. With this control, the IT lead decides what runs outside the Claude Code sandbox, and the programmers can't extend the list themselves. Anthropic announced it among the changes for admins in its December 12, 2026 changelog.